Estimated cost by model, tool acceptance, and session counts help show how a developer used Claude Code on a particular day, while lines of code, commits, and pull requests show the output. A Claude Platform organization can retrieve all six for each user, reported daily. They come from one place, the Claude Code Analytics API, which is part of Anthropic's Admin API.